# Following an ID from Lockfile to Live Session

Three identifiers carry a Claude Managed Agents app from setup to a run that a person can watch. This walkthrough covers sessions that the app starts itself, the conversational and Outcome shapes, using Python SDK call shapes.

## Agent and environment IDs

Running `ant apply` on the definition files writes the resulting IDs to `claude-lock.json`. Entries are keyed by the path that the plan printed, so an agent defined in `agents/research.md` is at `resources["./agents/research.md"].id`. The lockfile stays beside the definitions, committed with them in a repo, because losing it makes the next `ant apply` create duplicates. The app itself reads from its own config or env vars, where the IDs are copied a single time.

## The session ID

Each invocation loads those two values and creates a session, which is one run of the agent:

```python
sessions.create(
    agent=AGENT_ID,
    environment_id=ENV_ID,
    async_tools={"type": "enabled"},
    resources=[...],
    vault_ids=[...],
)
```

The returned `session.id` fills in the Console address for live viewing. Print it, replacing `default` with the workspace slug:

```
https://platform.claude.com/workspaces/default/agents/sessions/{session.id}
```

## What a valid session ID does not prove

`sessions.create()` fails with a 400 if `limited` networking blocks one of the agent's MCP server hosts. It does not catch a wrong credential, nor a blocked host that the agent contacts only from the sandbox while running. Both appear at first use. When the job relies on MCP servers, credentials or locked-down hosts, spend one cheap turn first: "Confirm you can reach the issue tracker and list 1-2 items; don't start the task." With no external dependencies, the probe is unnecessary.

## Starting work

Open the event stream, then send the kickoff message, then loop over events until the stop condition is met. The stream comes before the kickoff.